Every morning Deepa opens Claude Code in her team's billing service and pastes the same three paragraphs: how to run the tests, how modules are named, and why invoices pass through a queue before they reach the database. When she forgets the paste, she spends the first ten minutes explaining it all piecemeal.

The project's `CLAUDE.md` file replaces that ritual. It holds project-specific instructions that shape how Claude works in the repository, and Claude Code loads it into context at session start. Conventions, common commands and architectural context are exactly what belongs in it.

Deepa moves her three paragraphs into `CLAUDE.md`: the naming conventions, the test command and the explanation of the queue. One limit to keep in mind is that Claude reads this file as guidance, and Claude Code doesn't enforce it.